# Recipe: checking a private marketplace from a Git host's ZIP download

**Goal.** Learn how a plugin marketplace in a private repository would synchronize, using the Plugins API (Claude Enterprise organizations, Enterprise Admin API key).

**Why an archive.** `POST /v1/organizations/plugin_marketplaces/validate_repository` handles only public GitHub repositories, which it reads anonymously. Private repositories and other hosts go through `POST /v1/organizations/plugin_marketplaces/validate_archive`, which produces the same report: the health of `marketplace.json`, skipped plugins with reasons, and warnings. Neither connects, stores or logs anything to the Activity Feed.

**Ingredients.** A `.zip` of the marketplace directory, 32 MB or smaller, compressed with DEFLATE or STORE only. A host's download wraps everything in one folder, which is accepted, as are contents placed at the root.

**Method.** Send `multipart/form-data` with a single file part called `archive`, including a file name and with no extra form fields. In Python:

```python
client = anthropic.Anthropic()

with open("marketplace.zip", "rb") as archive:
    report = client.organization.plugin_marketplaces.validate_archive(archive=archive)

print(report.valid, report.ref, report.commit_sha)
```

**Reading the provenance.** `ref` is always `null` for an archive. (It is also `null` when a repository is validated at a commit SHA or on its unnamed default branch.) `commit_sha` holds whatever commit the host wrote into the ZIP comment field, if it wrote one, and that value is not verified.

**Limits of the workaround.** Uploading solves access to the repository, not to plugin sources outside it. External sources on GitHub are still fetched anonymously, so a private one comes back as not found; the code `marketplace_repo_sign_in_required` may appear as well. Sources on any other host are not fetched, normally earn the warning `marketplace_validate_source_not_checked`, and get checked at real synchronization.